An offer letter produced as a .docx file may still have gaps, such as an unfilled `[PROPOSED START DATE]`, and those gaps need to be easy to spot before the letter goes out. Anthropic's Small Business plugin handles this by starting from a base template with bracketed fields, which get real values or stay behind as clearly marked placeholders. That template is the reference file `offer-letter-template.md`, part of the job-post-builder skill in the anthropics/knowledge-work-plugins repository on GitHub.